Claude Enterprise is described on Anthropic's Claude for government page as "Not FedRAMP authorized today." Anthropic positions the plan for government uses that don't require FedRAMP authorization. The company says Claude Enterprise has enterprise-level security features that meet many standards of highly regulated industry, while its FedRAMP High offering is a different product, Claude for Government.